**Worked example: the headless wrapper loop**

The repository anthropics/cwc-long-running-agents, which offers example ingredients and not a turnkey harness, includes this wrapper for running a builder agent and an evaluator subagent headlessly:

```bash
while grep -q '"passes": false' test-results.json; do
  claude -p "Read PROGRESS.md and build the next unfinished feature per CLAUDE.md."
  VERDICT=$(claude --agent evaluator -p "Review the most recent commit against its spec.")
  [ "$(echo "$VERDICT" | head -1)" = "PASS" ] || echo "$VERDICT" > NEXT_FINDINGS.md
done
```

The first line checks the contract file, `test-results.json`, which holds one row per feature. The loop continues while any row reads `"passes": false`.

The second line starts the builder, which reads its progress notes and takes the next unfinished feature. Each pass is a fresh context.

The third line follows the invocation pattern `claude --agent evaluator -p "<review prompt>"` and captures the answer in `VERDICT`.

The fourth line inspects only the verdict's first line. Anything other than `PASS` sends the whole verdict to `NEXT_FINDINGS.md`. In the repository's design, `NEEDS_WORK` findings become the next builder session's starting prompt, although handling the verdict is up to whoever writes the loop.

Two points need attention when adapting the script. The first is stopping. The README says to exit when nothing in the contract file is failing, when a cycle makes no changes, or when a budget is hit. The `while` condition above covers only the first case. Running `touch AGENT_STOP` stops the run early.

The second is authorship of the contract. Here the builder writes `test-results.json`, with the verify-gate hook forcing an evidence read beforehand, and the evaluator's verdict stays separate. To make an all-true file mean "independently confirmed," have the wrapper write the contract on `PASS` instead.